**Q: In my experience Opus and Sonnet always get one system card apiece. Same deal for 5.6?**

Version 5.6 breaks that pattern. Claude Opus 5.6 and Claude Sonnet 5.6 are covered by one shared document, the Claude Opus 5.6 and Sonnet 5.6 System Card:

https://www.anthropic.com/document/claude-opus-5-6-sonnet-5-6-system-card

Your experience matches versions 4.5, 4.6, 5 and 5.5, where Anthropic gave the Opus model and the Sonnet model separate cards. Claude Opus 5.5 and Claude Sonnet 5.5, for example, need two links, while a single link serves both 5.6 models. The shared address names Opus first and repeats the version after each model name.